The party's gold total is wrong again in a tabletop role-playing campaign manager. A player said "sell the shield and buy two potions," `claude-sonnet-5-6` requested both actions in one Claude API turn, and the app started them simultaneously. Both read the same balance, and one update overwrote the other.

With parallel tool use, where one response contains several `tool_use` blocks, the developer picks the execution strategy according to what the tools do. Side effects, shared state, and ordering requirements are reasons sequential execution might be better. The sale and the purchase change one shared balance, so the app can run them in the order they appear. Looking up two spell descriptions is independent and read-only, which is usually safe to run concurrently for lower latency.

Under either strategy, the app returns one `tool_result` per call, together in the next user message.